**We want our claude.ai connectors available in self-hosted Claude Code sessions. Do I have to open mcp-proxy.anthropic.com for that?**

You don't. Sessions in a Claude Code self-hosted environment, which run on runners deployed inside your network, don't use `mcp-proxy.anthropic.com`, so it needs no entry in your allowlist for runner or session traffic. When connector delivery is enabled for your organization, your organization's claude.ai connectors reach sessions through `api.anthropic.com` instead. That host is already required on port 443 for any environment without a self-hosted Agent Proxy, since it carries the runner control plane and session streaming. Self-hosted environments are in public beta on Team and Enterprise plans.